A quantitative researcher has an idea for a trading rule and wants to test it against past market data. He needs to know how volatile two assets were over one set period, and also how their correlation shifted as time went on.

The Alpha Vantage MCP Server, which can be added to Claude from the Claude marketplace, provides both styles of calculation. It offers rolling and fixed-window analytics for volatility, correlation and performance metrics. A fixed window covers a single set period, while a rolling window moves along the timeline. The tools are named `ANALYTICS_FIXED_WINDOW` and `ANALYTICS_SLIDING_WINDOW`. The marketplace listing presents these analytics, together with the server's 50+ technical indicators, as "ideal for backtesting and building trading strategies." Backtesting, the checking of a strategy against historical data, is what the researcher plans to do.